Twice this month, Marcus learned from a colleague's message that the team's agent had stopped answering. He runs a Python Claude Agent SDK agent in a container built from the Claude Cookbook's "Hosting your agent" example, and he is about to write a script that sends it a test prompt every few minutes.

A liveness probe is the better tool. It is a check that the orchestrator (the system that manages the container's lifecycle) runs to see whether the container is still alive. The example's HTTP server, `server.py`, already exposes an endpoint for it:

```
GET /health
```

Marcus points his platform's probe at that path. With Docker Compose he uses `healthcheck:`, on Modal he uses Modal health checks, and on Kubernetes he uses a `livenessProbe`. No new endpoint has to be written.